Organization settings > Artifacts is where Team and Enterprise owners check the settings behind Claude Design in Claude. Artifacts defaults to on, and the rest depends on it: with artifacts off, people can't create designs in Claude or move anything from standalone Claude Design, and they don't see the "Claude Design lives here now" banner. Design and Slides (under Templates) and Organization-wide sharing also default to on. Design systems, under Templates too, defaults to on for Team plans and off for Enterprise plans.